**We're chasing a bug in a plugin. If I check out the marketplace's `last_sync_read_sha`, am I looking at what members are running?**

Not reliably. In the Claude Enterprise Plugins API, `last_sync_read_sha` on a marketplace is the commit that the last synchronization read from the repository, for example `9fceb02d0ae598e95dc970b74767f19372d61af8`. The versions served to members did not necessarily come from that commit. The field is `null` for a marketplace that is not synchronized.

To inspect the files members actually get, read the plugin's `served_version_id` and download that version's `.zip` archive with `GET /v1/organizations/plugins/{plugin_id}/versions/{version}/content`. That call requires the `read:plugins` scope and a version ID, because it does not accept `latest`.